Whether a Claude model still answers requests, and whether Anthropic recommends it, determines its lifecycle label. If calls fail because the model is gone, its state is Retired. If calls still work but Anthropic advises against the model, supplies a replacement and assigns a date for retirement, the state is Deprecated. A model that has stopped getting updates and could be deprecated later is called Legacy. Full support plus a recommendation for use earns the label Active.